**When the BlackRock Advisor Center plugin shows projected wealth in Claude, can it tell me how the numbers were worked out and how advisory fees are treated?**

Both topics fall under the `wealth-projections` skill in the BlackRock Advisor Center plugin, which is listed in the Claude marketplace. The skill explains modeled performance, projected wealth, methodology and advisory-fee treatment. It also explains unsupported performance or projection requests. It is used when you ask to show modeled performance or to project wealth. The plugin's listing describes the performance that this skill explains as modeled and the wealth as projected.